**I sent ten identical-prefix requests at once and none of them got a cache hit. Bug?**

*I thought the first to arrive would write the cache and the other nine would read it.*

This is expected behavior for Claude prompt caching. A cache entry isn't readable at the moment a request arrives. It becomes readable only once the first response begins streaming.

Your ten requests were all in flight before that point, so none could read what the others were still writing. Each paid full price, even though the prefixes were identical. The same holds for any N parallel requests on the Claude API. To get reads, let one request start streaming its response before you send the other nine.